**Two routes for fallback state in PHP, one each in Ruby and TypeScript**

PHP developers using Claude's client-side refusal fallback (beta middleware that retries refusals on another model) can supply its state either through the constructor's `state` or on the request. TypeScript and Ruby take it on the request. The object comes from `new BetaFallbackState()` in PHP and TypeScript, whose request option is `fallbackState`. Ruby spells things its own way:

```ruby
state = Anthropic::BetaFallbackState.new
# on the call:
# request_options: {fallback_state: state}
```